**Q: I'm fairly new to this, so bear with me. My understanding is that Claude Managed Agents had no sandboxing until the NVIDIA OpenShell support arrived. Have I got that right?**

No. Agents built with Claude Managed Agents already worked in isolated sandboxes when Anthropic announced the OpenShell support on Sep 28, 2026. The change concerns self-hosted sandboxes: NVIDIA OpenShell can now serve as the runtime for one, in public beta as of that announcement. Anthropic describes two things a team gains from running a self-hosted sandbox on OpenShell. The team can limit what an agent is able to do, and it can review what the agent did.